**Q: I think most-favored-nation clauses only show up under exclusivity in the claude-for-legal M&A diligence schema, with no column of their own. Is that so?**

That is mistaken, because they appear in two places. In the "M&A Diligence — Standard" schema of the corporate-legal plugin's tabular-review skill, the `exclusivity` column, labeled "Exclusivity / Non-Compete", has the options none, exclusive_supplier, exclusive_customer, non_compete, non_solicit, territory_restriction and most_favored_nation. It asks whether the agreement restricts either party from competing or contracting with others.

A separate column with the id `most_favored_nation`, labeled "MFN / Pricing Protection" (MFN stands for most-favored-nation), asks "Is there a most-favored-nation or pricing protection clause?" Its options are none, mfn_pricing, price_matching and benchmarking_right. So most_favored_nation is both an option of one column and the id of another.